**Q: Salesforce launched as an interactive connector in Claude on day one along with Asana and Figma, didn't it?**

It did not. In its January 26, 2026 announcement of interactive connectors, which are tools that open inside a Claude conversation, Anthropic listed Salesforce as "Coming soon." The stated plan was to bring enterprise context to Claude with Agentforce 360, enabling teams to reason, collaborate and act from a single, connected interface. One possible cause of the mix-up is Slack: it appeared as "Slack (from Salesforce)" among the nine tools that were usable directly in Claude on that date, while the Salesforce entry was separate and still to come.